**Where available skills are listed, and two additions that followed**

Seeing which skills were available became possible through the system message of the TypeScript Claude Agent SDK in release 0.1.25, which put that list on `SDKSystemMessage` in a field called `skills`. Plugins got their own entry in `Options` with release 0.1.27, under the name `plugins`. A budget flag came in release 0.1.30, spelled `--max-budget-usd`.